A team at an online furniture retailer wants Claude to sort incoming support emails into queues for deliveries, returns and complaints. The lead developer has opened the model list and is unsure which one to put in the request.

On Claude Platform, picking a model for support ticket routing comes down to balancing three things against one another: cost, accuracy and response time. The retailer's needs on each point decide the answer.

Claude Haiku 5.5 (`claude-haiku-5-5`) is the fastest and most cost-effective current model, so it serves the cost and response-time sides of the trade-off, and it suits ticket routing. The larger Claude Sonnet model is an option when the sorting job needs deep subject matter expertise, a large volume of intent categories or complex reasoning. With three plain queues, the furniture retailer has a simple problem and can begin with Claude Haiku 5.5.